An OAuth token used with Sign Out User on the Claude platform may be unable to sign out certain members: membership admins, and anyone whose roles grant owner, user management, or identity and access management. The beta organization Users API signals that limit on the token with HTTP status 403 and the code `cannot_sign_out_privileged_member`.